# Workshop handout: running one trial worker

In this lab you attach a worker, the process that runs an agent's tools, to a self-hosted Claude Managed Agents server. You need the three `export` lines that `cma-server-admin bootstrap` printed.

**Before you start.** Use a disposable machine if you can. The agent gets an unrestricted shell running as you, so it can read all that you can, including the keys in `.env` on a machine that hosts the quickstart stack.

**Step 1.** Open a new shell in which `ANTHROPIC_API_KEY` isn't set, which keeps the server API key out of the worker's variables. Run the three `export` lines.

**Step 2.** Ignore the start command that `bootstrap` printed, and run these commands:

```bash
mkdir -p "$HOME/cma-workspace" "$HOME/.config/cma"
cat > "$HOME/.config/cma/worker.inputrc" <<'EOF'
$include /etc/inputrc
set disable-completion on
EOF
histchars= HISTFILE=/dev/null INPUTRC="$HOME/.config/cma/worker.inputrc" \
  ant beta:worker poll --workdir "$HOME/cma-workspace"
```

The `mkdir` comes first because the worker won't make its own working directory.

**Step 3.** Answer these questions.

*An agent's command contains `!`. Which setting protects it?* The empty `histchars=`, which stops the shell behind the `bash` tool from taking `!` as a history reference.

*Will the shell save the agent's commands to a history file?* No. Under `HISTFILE=/dev/null` it neither reads nor writes one. These two settings and `INPUTRC`, which turns off completion, let commands run as the agent wrote them.

*A session has a repository. What happens?* This worker doesn't clone it. The session runs without the repository, and your client gets no error.

*Can the worker take on other jobs afterward?* No. It holds the environment key and runs all sessions' tools in a single process, so it serves local experiments only.